A transformation manager at a distribution company must pick a pilot area for AI agents and wants one where results can be proven with numbers. The 2026 State of AI Agents Report on claude.com singles out four functions as ideal proving grounds: software development, customer service, marketing and sales, and supply chain, logistics and operations.

The report gives three shared reasons. These functions involve high-volume repetitive work, they require fast iteration cycles, and they have clear performance metrics that make return on investment (ROI) measurable. Respondents' expected impact for the four ranged from 44% to 57%, and the report reads that closeness as multiple viable entry points rather than one dominant use case. For a distributor, that puts logistics and operations among the candidates alongside software development.